On-demand compaction, the Claude API beta (`compact-2026-09-04`) that returns a summary when a request carries `"compaction": {"type": "summarize"}`, does not accept a conversation with an unanswered tool call at the end. If the last `assistant` turn ends in a tool call, the application has to send that turn's tool results first. A compaction request made before those results are sent is rejected by the API.